A regional ferry operator once let its timetable agent query an MCP server on the company's private network. That project has ended, and the developer has simply stopped the containers, hoping this counts as closing the path.

The link is an MCP tunnel on Claude Platform, a research preview feature that routes traffic to MCP servers inside a private network. Retiring it properly means using the **Archive** action in the Claude Console: open the MCP tunnels page, select the tunnel's workspace, open the tunnel's row menu and choose **Archive**. The organization's admin role is required.

Two properties matter before clicking. The effect is immediate, so the tunnel accepts no more connections from that moment. It is also permanent, with no way to reverse it. The developer should first confirm that no agent still depends on the timetable server through this tunnel.